The arguments of a tool call reach a streaming Claude API client as pieces of JSON. Each piece is in `event.delta.partial_json` on a `content_block_delta` event whose `delta.type` is `input_json_delta`. With eager input streaming enabled on the tool (`eager_input_streaming: true`), the pieces come without delay. Ordinary text uses the same event type, but the delta is a `text_delta` and the words are in `event.delta.text`. In the TypeScript SDK:

```typescript
if (event.type === "content_block_delta") {
  if (event.delta.type === "input_json_delta") {
    process.stdout.write(event.delta.partial_json);
  } else if (event.delta.type === "text_delta") {
    process.stdout.write(event.delta.text);
  }
}
```